An intern at a publishing house is building a browser viewer for manuscripts. She has to open a PDF, report how many pages it has and fetch the first one, and she is unsure whether to count from zero or one.

In pdfjs-dist, the package of Mozilla's PDF.js library, page numbers start at 1. Anthropic's PDF skill reference (`skills/pdf/REFERENCE.md` in anthropics/skills) loads a file like this:

```javascript
import * as pdfjsLib from 'pdfjs-dist';

async function renderPDF() {
    const loadingTask = pdfjsLib.getDocument('document.pdf');
    const pdf = await loadingTask.promise;

    console.log(`Loaded PDF with ${pdf.numPages} pages`);

    const page = await pdf.getPage(1);
}
```

`getDocument()` returns a loading task, and the document itself comes from awaiting that task's `.promise`. After that, `pdf.numPages` gives the page count and `await pdf.getPage(1)` returns the first page.